**Decision guide: what to do next in Claude Design**

Claude Design is Anthropic's beta tool for making visual work with Claude. The choices below draw on the opinions and practices that Anthropic product designer Nate Parrott set out on July 24, 2026.

**If structure matters and polish does not yet,** ask for wireframes, which lay out a design without finished visuals. Parrott finds them much faster, and they hold Claude to higher-level structure, which makes them a good way to run through many ideas.

**If the feature belongs to an existing app or website,** connect GitHub or work from your local codebase in Claude Code. Claude pulls in your components and existing screens as its starting point. By Parrott's account, a few tries can reproduce your current designs with pretty high fidelity.

**If one element needs a change that Claude should make,** click it and speak. Dictation has to be enabled on your device first. Then select "comment" and click into the comment box, where your speech shows up as if typed.

**If only final touches remain,** skip the prompt. The direct editing tools rearrange, delete, edit text, resize and change colors, and they consume no tokens. Parrott thinks sizing and alignment are better judged by eye anyway.

**If the result is static,** consider how it could be alive. Parrott points to Bret Victor's talk "Stop Drawing Dead Fish" and its blurb, "Everything we draw should be alive by default." His favorite creations escape existing categories: docs with interactive simulations, slide decks that talk, diagrams that are also videos, and designs that are also their own editors.